An implementor of the Model Context Protocol (MCP), the open protocol connecting LLM applications with external data and tools, may need to track progress, cancel work or report errors. Version 2026-07-28 of the specification includes progress tracking, cancellation and error reporting, alongside caching, pagination, completion and subscriptions. These seven items are grouped together as MCP's additional utilities.